The `/content` suffix on `https://api.anthropic.com/v1/files/$FILE_ID` is what downloads a specific file, such as one that an agent wrote to `/mnt/session/outputs/` in a Claude Managed Agents (beta) session. Adding `-o downloaded_file.txt` makes cURL save the result under that name. The request sends `x-api-key` and `anthropic-version: 2026-10-21` only, with no `anthropic-beta` header.

```bash
curl "https://api.anthropic.com/v1/files/$FILE_ID/content" \
  -H "x-api-key: $ANTHROPIC_API_KEY" \
  -H "anthropic-version: 2026-10-21" \
  -o downloaded_file.txt
```